**Q: How can I look at my Zoom App's UI in a normal browser instead of launching Zoom for every change?**

Implement a fallback around the SDK's configuration call. The Debugging Guide in the Zoom plugin's `zoom-apps-sdk` skill (Anthropic's knowledge-work-plugins repository) calls `zoomSdk.config()` inside a try block. Success means the app is running in Zoom. If the call throws, the catch block starts browser preview mode, which renders the UI with mock meeting and user data. Here `initZoomApp` and `renderApp` stand for your own app's functions.

```javascript
import zoomSdk from '@zoom/appssdk';

let isInZoom = false;

async function init() {
  try {
    const config = await zoomSdk.config({
      capabilities: ['getMeetingContext', 'getUserContext'],
      version: '0.16'
    });
    isInZoom = true;
    initZoomApp(config);
  } catch (error) {
    isInZoom = false;
    initBrowserPreview();
  }
}

function initBrowserPreview() {
  const mockMeeting = { meetingID: '123456789', meetingTopic: 'Test Meeting' };
  const mockUser = { screenName: 'Dev User', role: 'host' };
  renderApp(mockMeeting, mockUser);
  console.log('Running in browser preview mode');
}
```